A workshop instructor plans to break one of an assistant's data feeds in front of a class and needs to know what the audience will see. The demo is the road trip planner quickstart in anthropics/claude-quickstarts, whose planner agent is configured on `claude-sonnet-5`.

The instructor turns header injection off for the National Park Service credential, so the placeholder that stands in for the key is sent unsubstituted, and then asks "is anything closed at the park right now". The 4xx rejection lands in the tool rail. According to the quickstart's README, the agent shows the status and body, retries the documented header location once, and then says plainly that NPS is rejecting its key while it keeps planning with the weather API. Setting the credential back to `injection_location: {header: true, body: false}` ends the exercise.